An engineering director at a medical software company is weighing an AI code scanner and asks a pointed question: if the model can find serious flaws for her staff, what stops someone with bad intentions from turning the same access around?

Anthropic's answer for Claude Security, given on August 21, 2026, rests on what the user actually receives. Claude Security uses Claude Mythos 5 to scan code that the customer owns. It returns detailed findings rather than raw outputs, and it does so without exposing the model itself.

Anthropic says this arrangement lets defenders use the capabilities of Claude Mythos 5 without the model becoming accessible to those who might misuse it. Her team would point the product at its own repositories and read the vulnerability findings that come back. At that date, Claude Security was in public beta for Claude Enterprise customers.